**Q: Someone in a meeting mentioned "Claude Platform on AWS" and I nodded along, assuming it was a nickname for Bedrock. Is it? And can it handle Messages API requests?**

It isn't a nickname. Claude Platform on AWS is listed as a platform in its own right among those supporting the Claude Messages API, separate from both Amazon Bedrock and Amazon Bedrock (bedrock-runtime). That gives AWS three distinct entries. As for your second question, yes: the Messages API, Anthropic's interface for prompting Claude models directly, has the status "Available" for all models on Claude Platform on AWS. The two Bedrock entries show that same status and the same model coverage.